A call to the Claude API's browser use tool can have side effects, such as opening a tab or producing a download event. Your application reports them in `state_changes`, a field of the `browser_state` content block that it returns in the tool result. Each tab that the call opened and that remains open at completion gets a `tab_opened` entry, and the same `tab_id` has to be listed in `tabs`, the block's inventory of open tabs. Sending `"state_changes": []` is rejected, so drop the field entirely if nothing happened.